Trying to stop a wedding-planning assistant from spinning up multi-step jobs across other agents, a developer blanked the relevant setting with `None` in the Python SDK:

```python
client.beta.agents.update(
    agent.id,
    multiagent={"type": "multiagent_20261001", "workflows": None},
)
```

The call did the opposite of what was intended. In Claude Managed Agents (beta), the `multiagent` block holds the settings that let an agent hand work to other agents, and a `null` on one setting inside it means "go back to the default". For `workflows`, the setting for dynamic workflows, the default is on, so this update turns them on.

That makes `null` the right tool for undoing a customization to a single setting. It is the wrong tool for switching dynamic workflows off. For that, the planner's developer sends the setting with a new type, `{"type": "disabled"}`, which replaces the stored setting.